**`betas` on the Models methods (Claude SDKs, API version 2026-10-21)**

`betas` is the parameter that sends beta headers with a request; C# and Go spell it `Betas`, and Java uses `.addBeta()`. In the SDKs for Claude API version `2026-10-21`, the non-beta Models methods stop taking it. The same methods in the beta namespace do take it:

| Language | Beta Models accessor |
|---|---|
| Python, TypeScript, Ruby | `client.beta.models` |
| C#, Go | `client.Beta.Models` |
| Java | `client.beta().models()` |
| PHP | `$client->beta->models` |